`#[tool(...)]` is the attribute that defines a tool in `rmcp`, the Rust SDK for the Model Context Protocol (MCP). A tool is a function that the LLM can call with user approval. The attribute goes on an async method and, in the example weather server, takes two arguments: `description`, and `output_schema = schema_for_output::<T>()`, which builds the JSON Schema that the tool advertises for its results. The `get_alerts` method carries this one, whose top-level array output is first allowed in MCP revision 2026-07-28:

```rust
#[tool(
    description = "Get weather alerts for a US state.",
    output_schema = schema_for_output::<Vec<Alert>>()
)]
```